**When you keep giving Claude the same corrections**

Repeating a correction is a useful signal. If you regularly remind Claude of your team's report layout, walk it through the same review checklist, restate a procedure with several steps, or supply a reference file or script so the result is right, then you have recurring work that should turn out consistently. That combination of repetition and consistency is what justifies writing a custom skill: a folder with a `SKILL.md` file of instructions that Claude loads for matching tasks.